For an agent loop on the Claude API to spread its token spending over many requests, the model needs a count it can watch across the loop, and a task budget supplies that. Nothing enforces the budget, though. A firm ceiling on any single response has to come from a separate setting, one the API enforces and the model never sees: `max_tokens`.